At a ski resort, a lobby kiosk should pass a guest's typed question to an agent session that is already open. The developer's first draft posts the question as one bare string and has no idea what wrapping it needs.

Claude Managed Agents (beta header `managed-agents-2026-04-01`) takes session input as events. The body of a SendEvents request is an object with an `events` array, and each entry states its `type`. A guest's question is a `user.message` event, whose `content` is itself an array of blocks:

```json
{
  "events": [
    {
      "type": "user.message",
      "content": [{ "type": "text", "text": "Which lifts open first?" }]
    }
  ]
}
```

There are two levels of `type`: `user.message` on the event and `text` on the block. In the Python and TypeScript SDKs the method is `client.beta.sessions.events.send`, and in Go it is `client.Beta.Sessions.Events.Send`. The SDKs add the beta header automatically.